An engineer at a recipe-planning startup has an Azure subscription and wants to call Claude, but has nothing yet to deploy a model into. The missing piece is a Foundry resource, the container in Claude in Microsoft Foundry that holds security and billing configuration and houses model deployments.

Provisioning starts at the Foundry portal, https://ai.azure.com/. There, the engineer either selects an existing Foundry resource or creates a new one. Location is the condition to check: the resource has to be in an Azure region where the chosen Claude model is available.

A second route leads to the same result. Creating a Foundry project creates a resource automatically, so an engineer who starts with a project doesn't need a separate resource-creation step. Either way, the resource name is worth noting, because it becomes part of the API endpoint.